Each tag key (a reporting category in the Claude Enterprise project tags beta) holds one value per claude.ai project, though a project can be tagged under several keys. Three projects show the effect:

| Project | `cost_code` | `team` |
|---|---|---|
| Market analysis | `CC-4410` | `research` |
| Contract review | `CC-4410` | `legal` |
| Hiring plans | `CC-2075` | `people` |

A report grouped by `cost_code` has two totals. Market analysis and Contract review add up under `CC-4410`, and Hiring plans stands alone under `CC-2075`.